Price quotes at a 3D-printing shop depend on a slicing step that runs on the shop's own machines. The backend sleeps until the agent's session goes quiet, then looks for work to do. After the team adopted async tools, some slicing requests were never picked up.

That loop assumes that Claude Managed Agents always emits `session.status_idle` when the client has to act. With async tools the assumption fails, because a tool call can be waiting on the client with no idle event emitted.

The backend should react to the tool-call events themselves on `GET /v1/sessions/{id}/events/stream`. When `agent.custom_tool_use` arrives for the slicer, it reads `evaluated_permission` to see whether to run the call, and it returns the outcome as `user.custom_tool_result` through `POST /v1/sessions/{id}/events`. The idle event and its `stop_reason` remain useful, but they are no longer the only cue.